Only the executor's first sampling call is counted when a developer measures a Claude API request that includes the advisor tool. Anyone planning costs or rate limits for such a request should read the number with that boundary in mind. This is how `messages/count_tokens`, the token counting endpoint, treats the advisor tool, which it supports alongside client tools while rejecting the remaining server tools.